Before leaving for lunch, Viktor starts a long cleanup of a game project in the Claude Code Desktop app, using bypass permissions mode. His worry is that a risky delete command will bring up a question and leave the session waiting until he returns.

Claude Code 2.1.309 changed how that moment is handled. In bypass permissions mode in the Desktop app and VS Code, a dangerous `rm` or `rmdir` used to raise a prompt. The release changed the prompt to deny the command at once, with a rewrite hint. The changelog gives the reason: so unattended sessions keep going.

If a dangerous `rm` comes up while Viktor is away, the command is denied immediately with the rewrite hint, and the session does not sit waiting for his approval.